A general counsel at a furniture retailer is reviewing a letter to a vendor that delivered late. He is tempted to make the subject heading explain everything, including the legal team's view of where the vendor is weakest and how far the company plans to push.

The `/demand-draft` skill in Anthropic's litigation-legal plugin, part of the claude-for-legal GitHub repository, sets two requirements for that heading, called the Re: line. It must be concise, and it must not reveal privileged strategy. A demand letter is an external document that the counterparty reads, and a letter that waives privilege because nobody paused to check is a failure the skill is built to prevent. The Re: line that `/demand-draft` produces, placed between the recipient address block and the salutation, therefore stays short and leaves out the team's privileged thinking.